An operations analyst runs an agent with a booking form open in one tab and a price list in another. She wants the price list refreshed and needs to be sure which of the two pages the action will touch. The Claude Messages API browser toolset settles this with `tab_id`, an optional string or null that names the tab to act on. Both `BrowserNavigateInput` (for the `navigate` tool) and `BrowserReadConsoleInput` (for `read_console`) accept it. When `tab_id` is omitted, the action applies to the active tab.

This `navigate` input reloads whichever tab is active:

```json
{"url": "reload"}
```

This one names the tab, with a placeholder standing for the real value:

```json
{"url": "reload", "tab_id": "<tab_id>"}
```

The `list_tabs` tool lists all open tabs with each tab's tab_id, title and URL.